**I'm new to this. I have `image.png` sitting on my disk and it isn't online anywhere. How do I show it to Claude from my TypeScript script?**

Read the file, convert it to a base64 string (a text encoding of the file's bytes), and embed that string in an image block. With the Claude API TypeScript SDK, the block's `source` has three fields: `type: "base64"`, a `media_type` (`"image/png"` for this file), and `data` with the encoded string.

```typescript
import fs from "fs";
import Anthropic from "@anthropic-ai/sdk";

const client = new Anthropic();
const imageData = fs.readFileSync("image.png").toString("base64");

const response = await client.messages.create({
  model: "claude-opus-5-6",
  max_tokens: 16000,
  messages: [
    {
      role: "user",
      content: [
        {
          type: "image",
          source: { type: "base64", media_type: "image/png", data: imageData },
        },
        { type: "text", text: "What's in this image?" },
      ],
    },
  ],
});
```